# Troubleshooting: a Java service has AWS access keys but uses the standard client for Bedrock

**Situation.** A Java service targets Claude in Amazon Bedrock on the `bedrock-mantle` endpoint. It has AWS access keys and needs requests signed with SigV4, the AWS request-signing scheme, but the client was copied from a prototype:

```java
AnthropicClient client = AnthropicOkHttpClient.builder()
    .baseUrl("https://bedrock-mantle.us-east-1.api.aws/anthropic")
    .apiKey(bearerToken)
    .build();
```

**Cause.** This is the standard-client path: the base URL follows `https://bedrock-mantle.{region}.api.aws/anthropic` and the API key slot holds a bearer token. It is valid, but bearer tokens are the only authentication it supports. It does no SigV4 signing.

**Fix.** SigV4 needs the SDK's Bedrock Mantle component, which in Java is `BedrockMantleBackend`:

```java
import com.anthropic.bedrock.backends.BedrockMantleBackend;
import com.anthropic.client.AnthropicClient;
import com.anthropic.client.okhttp.AnthropicOkHttpClient;
import com.anthropic.models.messages.Message;
import com.anthropic.models.messages.MessageCreateParams;

void main() {
    AnthropicClient client = AnthropicOkHttpClient.builder()
        .backend(BedrockMantleBackend.fromEnv())
        .build();

    Message message = client.messages().create(
        MessageCreateParams.builder()
            .model("anthropic.claude-opus-5-5")
            .maxTokens(1024)
            .addUserMessage("Hello, Claude")
            .build()
    );
}
```

`fromEnv()` finds the region through the default AWS Region provider chain. If `AWS_BEARER_TOKEN_BEDROCK` is still set, it outranks the AWS credential chain, so unset it when the access keys should be used.

**Spotting the pattern in other languages.** Bearer-only setups appear as `baseURL` with `apiKey` in TypeScript, `option.WithBaseURL()` with `option.WithAPIKey()` on Go's `anthropic.NewClient()`, and `BaseUrl` with `ApiKey` on C#'s `AnthropicClient`. Their signing replacements are `AnthropicBedrockMantle` (also the Python name), `bedrock.NewMantleClient()` and `AnthropicBedrockMantleClient`. PHP signs with `MantleClient`, Ruby with `Anthropic::BedrockMantleClient` and Rust with `bedrock_mantle::Client`.